Anthropic's guide "The AI investment firm" describes, under the heading "Front office: Research and diligence," how analysts and deal teams work with Claude as the first reader across their coverage universe, meaning the body of material they follow. The guide lists what that universe includes: filings, transcripts, broker notes, expert calls, data rooms and the firm's own research history.